**External-source plugins: which settings trigger a fetch**

A plugin with an external source is fetched by Claude Code only when one of four places sets it to `true` in `enabledPlugins`, the setting that says which plugins should be on. The four are your user settings (`~/.claude/settings.json`), a `.claude/settings.local.json` that git doesn't track, the `--settings` flag passed at launch, and managed settings. A project's shared `.claude/settings.json` isn't on that list, and a local settings file that git tracks doesn't qualify either.